The chat trap is a pitfall of Claude rollouts in which users default to short prompts with no connectors, the integrations that give Claude access to tools such as Google Drive, Slack, Salesforce or GitHub. Two countermeasures apply. Enablement must demo delegation side-by-side with chat. Users should also be pushed to authenticate their connectors at the time they get provisioned.